An inventory of enabled services at a freight-brokerage firm shows the Compliance API as on, though nobody remembers enabling it. Meanwhile, the developer of the firm's internal rate-quoting assistant finds that none of her workspaces have the safeguards the firm recently got access to.

Both observations fit how Enterprise Frontier Safeguards (EFS), in beta on Claude Platform on AWS, works. Getting access for an organization turns on the Compliance API for that organization. It doesn't turn EFS on for any workspace; an Organization Admin does that separately for each one in the Claude Console. Should the firm decide it no longer wants access, it can't remove it by itself and has to contact its Anthropic account team.